**Briefing: "Building with Claude on Google Cloud" at Code w/ Claude 2026**

"Building with Claude on Google Cloud" is one of the sessions at Code w/ Claude 2026. Its description frames it as a live build with a thirty-minute window, in which a project goes from zero to deployed. The starting point is therefore nothing at all, and the end point is a deployed application.

**The project.** The presenters say that they will build a feedback app. According to the session description, the work spans five roles and covers the full software lifecycle.

**The tools.** Claude and Google Cloud, the two names in the title, are both used in the build. Three further building blocks are listed alongside them: subagents, MCP servers, and custom skills.

**The audience's part.** Attendees are told that they can test the finished app. That opportunity comes at the end of the session.

The presenters' own wording brings the project, its scope and its tools together in a single sentence: "We'll build a feedback app spanning five roles and the full software lifecycle, using Claude and Google Cloud alongside subagents, MCP servers, and custom skills." The sentence is written in the future tense, so it states what the presenters planned to do in the session. The two numbers that define the plan are thirty, for the minutes that the build is given, and five, for the roles that it spans.